A GitHub Actions workflow has its OIDC token, a Google Cloud workload can get a Google-signed identity token from the metadata server, and an Okta service application obtains one through the client-credentials flow. AWS workloads have STS web identity tokens, while Microsoft Entra ID offers Managed Identity (IMDS). Any of these can replace a static key for calling the Claude API directly, by being exchanged for a short-lived Anthropic access token through Workload Identity Federation.